**Which of our keys can read the event log?**

A developer at a fitness-wearable company is building a weekly digest of what happened across the organization's Claude account. She tries the key that the app uses to call models, and it doesn't work.

The digest needs the Compliance API's Activity Feed, which holds organization-wide activity events. Any key that has the `read:compliance_activities` scope can read it:

```
GET /v1/compliance/activities
```

Two key types work with the feed. A Compliance Access Key (`sk-ant-api01-...`) is created on the API settings page in claude.ai, where the **Scopes** column lists what each key carries. A Console Admin API key (`sk-ant-admin01-...`) is created in the Claude Console; it has no selectable scopes, and its scopes depend on when it was created. Claude API keys (`sk-ant-api03-...`) and Analytics API keys don't work with the Compliance API.

The Compliance API must be on for new events to be recorded.